# Worked example: a scripted Claude Code run that auto mode could not check

Suppose a script calls `claude -p` through a gateway, with Claude Code 2.1.337 in auto mode, the mode in which a safety check examines Claude's actions. During the run, the safety check is refused, so one action cannot be checked.

**What the script sees.** Version 2.1.337 changed how such a run ends. Both `claude -p` and SDK runs now finish with exit code 1 and this result when auto mode could not check an action:

```
is_error: true
```

**What the person reads.** On gateways, cloud providers and self-hosted runners, the release improved the explanation. When the safety check is refused or may be blocked, either Claude or the session's error says so and names who can fix it.

**How to opt out.** A script owner who does not want unchecked actions to end the run this way sets an environment variable:

```bash
CLAUDE_CODE_DISABLE_UNCHECKED_ACTIONS_ERROR=1
```

**Related changes.** The same version became better at detecting streamed replies that were damaged on the way, so fewer tool calls run on incomplete input. It also improved MCP tool calls after a conversation is compacted on third-party providers, or with telemetry or feature flags turned off: Claude now knows which tools it had loaded and can load them again. For sessions where a person answers, auto mode reads a short reply such as "yes" together with Claude's question in more places, among them Remote Control and Team and Enterprise cloud sessions.